Step 5, "Upkeep", is part of the skill in Anthropic's single-agent-loop-kit repository on GitHub and lives at `skill/steps/05-upkeep.md`. It sets out the habits that keep a single agent good when many teams add to it. The kit moves a multi-agent system toward one agent loop by folding subagents, which means turning each one into a skill and tools in the main agent. Upkeep is meant to be run after the first fold, and again whenever the plan is finished or the model changes.